**If my Ruby schema keys are symbols, what about the values?**

*Style question, maybe a silly one. I'm typing out a JSON schema as a hash for Claude's Ruby SDK and can't tell how far the symbols go.*

Symbols can cover the keys. For a raw schema sent to Claude structured outputs (schema-constrained responses), write the values as ordinary strings, arrays and booleans:

```ruby
schema: {
  type: "object",
  properties: {
    name: { type: "string" },
    demo_requested: { type: "boolean" }
  },
  required: ["name", "demo_requested"],
  additionalProperties: false
}
```

Notice that `name` shows up in two forms: as a symbol key under `properties`, and as the string `"name"` in the `required` array. Type names such as `"boolean"` are strings, while `additionalProperties` takes the literal `false`. The whole hash goes under `format`, inside `output_config`, next to `type: "json_schema"`.